# Pre-deployment checklist: credentials for a Java application that calls Claude

Work through these items before shipping code that uses the Anthropic Java SDK.

**1. Identify how the client gets its settings.** The SDK offers three routes.

- *From outside the code.* `AnthropicOkHttpClient.fromEnv()` returns an `AnthropicClient` configured from system properties or environment variables.
- *From the code alone.* `AnthropicOkHttpClient.builder().apiKey("my-anthropic-api-key").build()` passes the key directly.
- *From both.* The builder has its own `fromEnv()` step, which can be followed by explicit options:

```java
AnthropicClient client = AnthropicOkHttpClient.builder()
    .fromEnv()
    .apiKey("my-anthropic-api-key")
    .build();
```

**2. If `fromEnv()` is involved, confirm the names.**

| Setting | System property | Environment variable |
| --- | --- | --- |
| API key | `anthropic.apiKey` | `ANTHROPIC_API_KEY` |
| Auth token | `anthropic.authToken` | `ANTHROPIC_AUTH_TOKEN` |
| Base URL | `anthropic.baseUrl` | `ANTHROPIC_BASE_URL` |

Where both names in a row are set, the system property takes precedence. For a credential set outside the code, prefer the environment variable to the `-D` flag, since other users of the same computer might be able to read the command line.

**3. Find out what kind of key the application holds.** A personal key or a service account key that is scoped to the organization needs one more piece of information on its requests: the workspace ID, sent in the `anthropic-workspace-id` header. This depends on the key, so it applies whichever of the three routes supplied it.